A crossword-construction app still runs on Claude 4-series models. Its `place_word` function sometimes receives grid coordinates as strings, and the developer assumes that guaranteed argument types would mean upgrading to a newer generation first.

That may not be necessary. Strict tool use, which makes tool inputs follow a JSON Schema once `strict: true` is set on the tool definition, is supported on six 4-series models. The Opus ones are claude-opus-4-8, claude-opus-4-7, claude-opus-4-6 and claude-opus-4-5-20251101. The Sonnet one is claude-sonnet-4-6, and the Haiku one is claude-haiku-4-5-20251001.

If the app's model ID is among these, the developer can add the flag beside `name`, `description` and `input_schema` and keep the model. Inputs follow the schema when the stop reason is `tool_use`. Anthropic keeps separate structured outputs guidance for Claude 5.5 and earlier models, which is worth reading before the change.